A 400 error in the middle of a Claude Fable 5.2 conversation can trace back to an edit: the code altered `system`, changed `tools` or modified an earlier message, then returned the model's thinking blocks. Projects arriving from Claude Opus 5.5 should look for such requests ahead of the switch. Projects already clean on Claude Opus 5.6 can skip a retest, because both models catch identical edits. The mechanism that rejects these requests is the prefix check, which every Claude Fable 5.2 request receives.